**Python Claude Agent SDK: source distribution has no bundled binary**

The Python Claude Agent SDK (`claude-agent-sdk`) normally bundles a native Claude Code binary. If pip installs the SDK's source distribution instead of a platform wheel, no binary is bundled. ARM64 Windows is an example of a platform where this happens. To fix it, install Claude Code natively; the Python SDK then finds that installation on the `PATH`.